The "hosted on Anthropic" option is a way of using Claude in Microsoft Foundry, and it was previously the Foundry preview. Anthropic directs customers to it in two cases: when they need the full set of API features, or when they need a Claude model that is not on Azure yet. It stands beside the generally available option, which is hosted on Azure.